**Getting the complete message from a Claude API stream in Python**

In the Claude API Python SDK, `client.messages.stream()` opens a streamed request as a context manager. Its `text_stream` attribute yields text as it is generated, and `get_final_message()` returns the full message once streaming is done. The two work together, so a program can show output live and still end up with a complete message object.

```python
with client.messages.stream(
    model="claude-opus-5-6",
    max_tokens=64000,
    messages=[{"role": "user", "content": "Hello"}]
) as stream:
    for text in stream.text_stream:
        print(text, end="", flush=True)

    final_message = stream.get_final_message()
    print(f"\n\nTokens used: {final_message.usage.output_tokens}")
```

First, loop over `stream.text_stream` and print each piece. Pass `flush=True` to `print`, together with `end=""`, so that tokens appear on screen immediately.

Second, call `stream.get_final_message()` after the loop and while still inside the `with` block. The returned object is the whole message, and the count of output tokens is at `final_message.usage.output_tokens`.

Third, leave the bookkeeping to the SDK. The helper assembles the text, the tool inputs and the usage on your behalf, so there is no need to concatenate fragments or pull token counts out of individual stream events. Read those values from the final message.

The display loop is optional. When an application only needs the finished response, streaming is still the recommended default: `get_final_message()` delivers the complete response with timeout protection, and your code never has to handle an individual event.